# What the MCP Tunnel Architecture Secures, and What the Operator Secures

MCP tunnels on Claude Platform are in research preview, and a team must request access (https://claude.com/form/mcp-tunnels) before trying them. Claude Enterprise handles expiry tracking, compromise response and tunnel removal through separate procedures, so the guidance here is for Claude Platform.

Three protections come with the architecture: connectivity is outbound-only, traffic is encrypted end to end, and IP addresses are validated. These defaults are strong, yet the security of the tunnel stack, meaning the deployed components such as the proxy and cloudflared, also rests on how it is configured and operated.

The operator's share can be pictured as layers. At the network layer, the proxy's `upstream.allowed_ips` setting is its primary defense against server-side request forgery (SSRF). It should hold the smallest CIDR ranges that still cover the MCP servers.

At the application layer sit the upstream MCP servers, which are the servers behind the tunnel. Each one should require OAuth as the MCP authorization spec describes. The tunnel already authenticates the transport, and OAuth adds defense in depth above it while making user-level authorization possible at the data layer. A server should also offer nothing beyond the tools and data that its purpose requires.

The administrative layer is the Claude Console, where tunnels, federation rules and service accounts are managed. Enabling SSO for the organization applies the identity provider's session controls to the admins who are able to change those resources.